Imagine a non-streaming Claude API call in which the first model writes part of a reply, declines, and a second model then answers. Both attempts are charged. The answering attempt is billed, and so is the one that stopped midway, even for the output that the response left out. This rule comes from the pricing of server-side fallback, the beta feature in which the API retries a refused request on a different model.